**A clean environment is not the whole job**

Sofia, a site reliability engineer, removed every token from her shell profile and gave each local Model Context Protocol (MCP) server its own narrow credential. She considers the credential work finished until a colleague asks what stops a server from simply opening her home directory.

Nothing she has done so far stops it. Directories such as `~/.ssh` and `~/.aws` are credentials on disk, and a local MCP server launched directly can read anything her account can read. Cleaning up environment variables leaves those files exposed.

Process isolation is what actually keeps them out of a server's reach. Sofia runs each third-party server in a container, for example with Docker or Podman, and mounts only the directory the server is meant to work on. Neither `~/.ssh` nor `~/.aws` is among the mounts.